Under the Sid `AnthropicRolesAssumeWithExternalIdAndPurpose`, five roles in Anthropic's Enterprise Frontier Safeguards (EFS) CloudFormation template for a customer-held Amazon S3 bucket grant `sts:AssumeRole`: ingest, read, maintenance, media-erasure and verify. The grant takes effect only if four conditions are all true for the same call:

- `aws:PrincipalArn` matches `arn:aws:iam::804820989669:role/anthropic-storage-broker-*`.
- `aws:PrincipalOrgID` equals Anthropic's AWS organization ID.
- `sts:ExternalId` equals the value built for this stack.
- `sts:SourceIdentity` is one of the purposes that the role lists, such as `anthropic-efs-read` for the read role.